**Q: I keep seeing "Claude 5.5" mentioned. Which model actually started that family?**

Claude Opus 5.5 started it. Anthropic introduced Claude Opus 5.5 as the first model in the Claude 5.5 family, so the 5.5 line began with an Opus model. In its changelog entry for the release, Anthropic measured the new model against two others: Claude Fable 5.1, whose performance Anthropic says Opus 5.5 matches on most work, and Claude Opus 5, which Anthropic says costs more to run on typical workloads. If you see a reference to the opening release of the Claude 5.5 family, it means Claude Opus 5.5.